The Claude API's beta Archive Federation Issuer endpoint (`POST /v1/organizations/federation_issuers/{federation_issuer_id}/archive`) is idempotent. A federation issuer is an external OIDC identity provider registered for workload identity federation, and its `archived_at` field holds the archive timestamp. Calling the endpoint again on an issuer that is already archived returns that issuer with the original `archived_at` value rather than a new one. The call requires an OAuth access token with the `org:admin` scope.